A full-stack developer updates Claude Code and has three questions. Will Claude leave her own dev server running in auto mode? Why does a company connector now prompt on every call? And why does signing in to an MCP server fail with a provider that accepts a single port?

All three trace to Claude Code 2.1.341.

Auto mode now tells Claude to stop only the programs it started, unless she asks it to stop another. A server she launched herself isn't among those.

For claude.ai connectors that her organization limits, tools without a setting of their own now ask before every use.

The release also changed how MCP sign-in picks its local port. If a provider accepts only one port, she sets that port with `--callback-port`.